Priyanka has been handed a folder of more than two dozen image files for a research report. She would rather not open each one to learn what it shows.

The initiating-coverage skill in Anthropic's financial-services repository covers this in Step 5 of Task 4, which tells Claude to create a chart index. The index is a text file documenting all the charts. In the skill's sample function, `create_chart_index()`, each entry pairs a filename with a description, and mandatory charts carry a tag. Two entries from its `required_charts` list show the format:

```python
"chart_01_stock_price_performance.png - Stock Price Performance (12-24M)",
"chart_32_valuation_football_field.png - Valuation Football Field [MANDATORY]",
```

With that file, Priyanka can match each image to its subject and see which ones are mandatory.